Claude account phone verification limits which numbers it accepts. At this time, a number must come from one of Claude's supported locations. Several kinds of numbers cannot be used to verify an account: VoIP numbers, Google Voice, phone numbers created using apps, landlines, and any other number that can't receive texts.